The Enterprise Admin Console hosts an organization's Claude Desktop 3P settings at Anthropic, but the console alone doesn't keep a device on those settings. For that reason, administrators should decide which device, network, and provider controls they want and add them while preparing devices, before the first user signs in to Claude Desktop.